A `user` message on the Claude API can't hold a thinking block, the content block that carries Claude's reasoning. If one is found there, the API returns a 400 `invalid_request_error`:

```text
messages.{i}.content: thinking blocks may only be in `assistant` messages
```

The repair is a move: put the block back in the specific assistant message that it came from.